Priya, a systems administrator at a county library system, is partway through preparing Claude for Government when she is called into a meeting. She has also been writing down each choice in a notebook, assuming she will have to enter everything a second time in the regular admin screens.

The notebook is unnecessary. In Claude for Government, each step of the tenant setup wizard changes the very settings that its counterpart page in the full admin portal changes. A routing rule she adds in the wizard, for example, is the tenant's actual rule and not a draft that must be copied elsewhere.

She also doesn't have to finish in one sitting. Clicking **Continue later** exits the tenant setup wizard from whichever step she is on, so Priya can use it now and go to her meeting.